**Q: How do I see what a Claude Managed Agents session has consumed so far?**

Read the session's `usage` field. It reports cumulative `input_tokens`, `output_tokens` and `cache_read_input_tokens`, plus a `cache_creation` breakdown with 5-minute and 1-hour entries (the cache TTL is 5 minutes by default). It also includes `list_cost`, in whole US cents priced at public list rates, along with `active_seconds` and `server_tool_use` counts.

The same snapshot arrives as a `session.usage` event right before every idle. These figures are for cost tracking. To enforce a cap on spending, you need a session budget, set through the `budget` field when the session is created.